The structured outputs grammar cache, which stores the grammars that the Claude API compiles from JSON schemas, is sensitive to a request's tools. When a request uses both structured outputs and tool use, changing its set of tools invalidates the cache. This rule holds on Claude Mythos Preview and on every model with a version number of 5.5 or lower, such as Claude Fable 5.2.